Only workspaces with 30-day retention fall outside zero data retention (ZDR) access once it is on in the organization serving your customers ("end customers"). All the rest are covered, even the Default Workspace. For that reason, the workspace meant for end customers who aren't eligible has to be ready before any of their requests go to the covered Claude models. For a company that has Legacy ZDR, what grants this access is accepting the Platform Zero Data Retention terms in the Verification Portal.